Priya runs a nightly data job under an automation account in her company's Anthropic organization. She keeps a text file of the team areas that account has been let into, and the file is out of date.

The Anthropic Python SDK can replace the file. A service account's workspaces are managed through `client.organization.service_accounts.workspaces`. Its `list(service_account_id, **params)` method sends GET /v1/organizations/service_accounts/{service_account_id}/workspaces and returns `SyncPageCursor[ServiceAccountWorkspaceMember]`. When the job needs one more workspace, `add(service_account_id, **params)` sends a POST to the same path and returns a single `ServiceAccountWorkspaceMember`. Both methods take the service account's ID as their first argument, so they suit someone who starts from the account, as Priya does.

```python
# client is the SDK client; params holds the request's parameters
memberships = client.organization.service_accounts.workspaces.list(service_account_id)
added = client.organization.service_accounts.workspaces.add(service_account_id, **params)
```